In the Claude marketplace, the Verified developer tier means that Anthropic has verified the identity of the developer behind a plugin. One listing with this tier, filed under both the Engineering and Code categories, is a plugin by Thinh Le for making web apps feel responsive. Its name is Smooth UX.